**One recovery routine for three thread failures**

A client of Claude's message threads (beta) may find that the server can't continue the thread (404 `thread_not_found`), that it lost the response which already continued an `id` (400 `thread_already_continued`), or that it prefers not to wait for a still-running continue request (400 `thread_continue_in_flight`). A single routine covers each case: resend the entire conversation in a fresh Messages API request carrying `"thread": {"type": "create"}`. That action is called a replay.